**One input price for every token in my cost estimator?**

*I'm writing a cost estimator for Claude API traffic that uses prompt caching. The plan is to add up the input counters in `usage` and multiply by the model's input price. Any reason not to?*

That would misstate the bill, because the three counters are priced differently. Uncached tokens, reported in `usage.input_tokens`, cost full price. Tokens written to the cache, reported in `usage.cache_creation_input_tokens`, cost about 1.25x, so a write is more expensive than plain input. Tokens served from the cache, reported in `usage.cache_read_input_tokens`, cost a fraction of full price.

That read fraction differs by model, and no single figure holds for all Claude models. Keep it as a per-model setting in the estimator, and multiply each counter by its own rate.